Nothing came back but an empty list, and the developer of a library-catalog assistant isn't sure whether to celebrate. He is writing a startup check for a service that fetches cases Anthropic sends for investigation, and his organization has none right now.

An empty list is a pass. To test access to the Safety Cases API, a beta part of the Compliance API, list your Safety Cases at `/v1/compliance/review/cases`. A 200 response means that the caller can list them, whether or not the list has entries. The same test applies on Claude Platform, Claude Platform on AWS, and Claude Models on Google Cloud (Anthropic managed), each with its own credentials and base URL.

His check should therefore look at the status code and ignore the number of results. It must also send the `anthropic-version` header, which every Safety Cases API request needs, this test included.